A contributor finishing her first patch to the anthropic-sdk-python repository notices that the tests seem to run several times over, and she wants to know why. The repository's CLAUDE.md describes `./scripts/test` as running a matrix. The suite runs on the oldest supported Python and on the newest, both under Pydantic v2. It then runs again under Pydantic v1, but on the oldest Python only, because Pydantic v1 doesn't support the newest. On the newest Python the script also runs the MCP tests against `mcp>=2`.

When she is chasing one failure and doesn't need every combination, she can set the `UV_PYTHON` environment variable, which makes the script run a single Python version. The command itself stays the same:

```sh
./scripts/test
```